**Q: Why would I pay to run my unchanged Claude API setup through the eval twice? Feels like wasted budget.**

The second run is how you learn the noise. Two runs of an identical setup won't necessarily take the same time, and the gap between them shows how much latency moves with no change at all. Without that gap, you have nothing to judge your change against.

Suppose the two unchanged runs differ by 0.8 seconds and your change comes in 0.5 seconds faster. That difference falls inside the gap, so the finding is "can't tell". It isn't "no change": the change may have an effect that this comparison couldn't distinguish from ordinary variation. If the budget can't hold repeats on the whole eval, use a slice and call the result a direction.